**Q: Budgeting for a coding agent that runs for hours at a stretch. Which Claude model was made for that, what does it cost, and is there a catch?**

Look at Claude Opus 5.6, which Anthropic launched on December 21, 2026 for long-running agentic coding and knowledge work. You call it with the model ID `claude-opus-5-6`. It was priced at $4 USD per MTok (million tokens) of input and $20 USD per MTok of output.

The catch is data retention. Claude Opus 5.6 requires 30-day data retention, unless your organization is eligible to use the model with zero data retention (ZDR). Anyone who uses ZDR, or who reaches Claude through a cloud platform, should check that they meet the data retention requirement.